**The first message on each of my Claude Managed Agents workflow threads has no agent name. Where does it come from, and can I regex the task details out of it?**

It is the workflow's prompt, and you shouldn't parse it. During a workflow run in Claude Managed Agents (beta), the server runs a workflow, meaning a program authored by the primary thread's agent. On every session thread that the run creates, the first `agent.thread_message_received` event holds the prompt that this program wrote.

On that event, `from_session_thread_id` is the primary thread's ID, and the API leaves `from_agent_name` unset, so the missing name is expected. The API makes no guarantee about the prompt's text, which means a regex built on the wording you see now has nothing stable to rely on. To associate a thread with its run, use `workflow_run_id`.